**Q: My bot needs to show which mention groups a Zoom Team Chat channel has and who belongs to each. I think a single read scope handles both lists. Is that so, and what about creating or deleting a group?**

A: Yes, one read scope covers both lists. According to the granular OAuth scopes reference in the partner-built Zoom plugin for Claude (anthropics/knowledge-work-plugins), "List channel mention groups" and "List the members of a mention group" both use `team_chat:read:mention_group`. Creating a channel mention group uses `team_chat:write:mention_group`, and deleting one uses `team_chat:delete:mention_group`. Each of the three has an admin variant: `team_chat:read:mention_group:admin`, `team_chat:write:mention_group:admin` and `team_chat:delete:mention_group:admin`.